**Q: I assumed FullEnrich picks the legal basis when I run Waterfall Enrichment through its Claude plugin, since it does the lookups. Is that right?**

No, that decision sits with you as the customer. Waterfall Enrichment is the FullEnrich service that queries third-party contact-data providers in sequence. According to FullEnrich's Claude marketplace listing, FullEnrich processes those lookups on the customer's instructions under its Data Processing Agreement (DPA), and "the customer determines the purpose and appropriate legal basis."

For the California Consumer Privacy Act (CCPA), the listing says that the commitments for Waterfall Enrichment are set out in section 3 of the DPA. The agreement is published at https://fullenrich.com/data-processing-agreement.